`override_info` is the record that the Decision & Notification subskill of Anthropic's Prior Authorization Review Skill uses to document a reviewer's override of a recommendation. The reviewer selects a new decision (APPROVE/DENY/PEND) and supplies a reason, and five fields capture the change, with the date set by `datetime.now().isoformat()`:

```python
override_info = {
    "override_applied": True,
    "original_recommendation": "[original]",
    "final_decision": "[new]",
    "override_reason": "[reason]",
    "override_date": datetime.now().isoformat()
}
```